**Troubleshooting: Claude Opus 5.6 falls short on your evals**

**Symptom.** You chose the capability-first approach, which starts on a highly capable model and optimizes for efficiency afterward. The application runs on Claude Opus 5.6, but your evals (tests of your own use case) show that it misses requirements.

**Check the fit of the approach.** Capability-first is meant for complex reasoning, scientific or mathematical applications, tasks that need nuanced understanding, cases in which accuracy outweighs cost, and advanced coding or high-autonomy agentic work.

**Check the prompts.** After implementation, the next step is to optimize prompts using the prompting guidance for Claude Opus 5.6. Evaluation follows that step, so tune the prompts and then measure again.

**Check the effort level.** The effort parameter, supported by several Claude models, trades intelligence for speed and cost. Tuning it often works better than switching models. Begin at the recommended level for your model and adjust according to eval results, including runs at `xhigh` or `max`.

**Escalate when the condition is met.** If evals at `xhigh` or `max` effort still come up short on demanding reasoning or long-horizon agentic work, move to Claude Fable 5.2 (`claude-fable-5-2`). It is the most capable Anthropic model that every customer can use, and it is built for those two kinds of work.

**If the evals pass instead.** Once Claude Opus 5.6 meets requirements, continue refining the workflow and try a lower effort level or a more efficient model.